**Edge-case examples for support ticket routing**

Edge-case examples given to Claude can improve its performance when it routes support tickets. The claim comes from the evaluation set of the Claude Cookbook retrieval augmented generation (RAG) guide, published July 2, 2024 and written for Claude 3-era models. In the guide's recorded run, an answer on this topic generated by Claude 3 Haiku discussed implicit requests, emotional prioritization, intent versus routing, and issue prioritization, and the judge, Claude 3.5 Sonnet, marked it correct.